AES-256-GCM is the cipher that protects stored data in one persistent-memory plugin for Claude. The protection is encryption at rest, meaning it covers the data as it is stored, and for fresh installations it is turned on by default. The plugin with this default, stated for fresh installations specifically, is Perseus Vault on the Claude marketplace.